Provenance of expected outputs is one of two questions that `/claude-api build-eval` puts directly to the owner of a Claude app when an eval set already exists. The expected outputs may be human-written, human-verified, or produced by a model, and in the last case the workflow needs to know which model. The second question is whether the inputs still represent real traffic. Neither answer is inferred. Alongside these questions, the workflow reads the cases and audits the cases, runner and grader, reporting its findings before deciding how much to reuse.